**Silent `@claude` mentions caused by absent credentials**

A GitLab comment can mention `@claude` correctly and still get no response, because the job lacks the variables that connect it to a model provider. This is one of the standard checks for the beta Claude Code GitLab CI/CD integration. Look at the project's CI/CD variables and confirm that the ones for your setup exist. On Amazon Bedrock or Google Cloud's Agent Platform, those are the cloud provider variables. On the Claude API, the variable to look for is `ANTHROPIC_API_KEY`.